Every request from a board-game rules helper begins with the same long rulebook. The developer turned on prompt caching in the Claude API so that repeated text would be reused, but her only evidence that it works is a hunch.

Rows from the Usage and Cost Analytics API settle it, provided her organization has a credential. `GET /v1/organizations/analytics/usage` splits each row into these fields:

```
uncached_input_tokens
cache_read_input_tokens
cache_creation.ephemeral_5m_input_tokens
cache_creation.ephemeral_1h_input_tokens
output_tokens
```

The real cache hit rate comes from setting `cache_read_input_tokens` against `uncached_input_tokens`. Cache creation is kept out of both figures and reported in its own two fields, with output counted separately again. The report covers the whole organization, so she checks that its models and volume plausibly match the rules helper before trusting the rate as that product's.